A Claude Console organization can call the beta IP allowlist endpoints, just as a Claude Enterprise organization can. It cannot call the endpoints for groups, custom-role reads, or Claude Academy enrollments, nor the Spend Limits API or the Plugins API. The Claude Tag API, project tag endpoints, and Claude Code Managed Settings API, all in beta, are closed to it as well. Those make up the Enterprise-only part of the Admin API.